**Working on the build server from a laptop**

Wei keeps a large repository on a shared build server. To get Claude's help, she copies files to her laptop, works on them in Code, and copies them back. Code is the embedded Claude Code interface in Claude Desktop on third-party (3P).

Remote sessions over SSH remove that routine, because they let users run Code sessions on another machine. Wei can't start one yet. The feature is off by default and stays off until an administrator sets up SSH remote sessions and allows hosts.

The default has a specific reason: a session can send the inference credential to the host. Wei's administrator should take that into account when deciding whether to allow the build server. If it is a Linux SSH host, preparing it for the sandbox also means checking and installing two packages.